So that the Claude Console and the Claude API start from the same setting, a prompt newly created in the Console uses a temperature of 1, matching the API default. Before February 24, 2025, new Console prompts defaulted to 0. Saved prompts that existed at the time of the switch kept their settings as they were.